A clinic-software vendor summarizes patient visit notes with Claude and has signed a Business Associate Agreement (BAA) with Anthropic. An engineer assumes the agreement extends to any new safeguard they switch on for that summarizer's workspace.

It doesn't extend to Enterprise Frontier Safeguards (EFS), which is in beta. EFS is not a HIPAA-eligible service, and the BAA doesn't cover it. Protected health information (PHI), such as those visit notes, must never go to a workspace that has EFS on. On Claude Platform, accepting the EFS terms grants access only to organizations that don't process PHI, and holding a BAA leaves that rule unchanged. The vendor keeps the summarizer in an organization that doesn't get EFS and considers EFS only for an organization free of PHI.